A pension fund analyst has finished reading about a company's top managers. His committee will also ask who oversees them, how much stock insiders hold and how the leaders are paid.

Step 3 (Management Research) of the initiating-coverage skill's company research workflow closes with a governance assessment that takes up these questions. The skill is in the equity-research plugin of Anthropic's GitHub repository anthropics/financial-services.

The assessment has four parts: board composition and independence, key board members and their backgrounds, insider ownership percentage, and executive compensation structure. It follows the work of identifying the executives, researching them and writing their bios. For a public company, the same workflow names the DEF 14A proxy statement as the filing that provides executive compensation and board composition, which gives the analyst a document to open.